**Removing a plugin marketplace in Claude Code just takes it off the list, right? My plugins' settings stay?**

They don't stay. When you remove a marketplace, the settings and saved data of its plugins are deleted. Claude Code 2.1.327 (November 17, 2026) changed the question that `/plugin` asks before the removal so that it says this outright. Read that confirmation before agreeing, and hold off if any plugin from that marketplace has settings or saved data that you still want. The same release also fixed a display problem in `/plugin`: a marketplace's page stopped showing an error that belonged to another marketplace.